**Troubleshooting: the message history vanished halfway through a task**

*Applies to:* the Anthropic Python SDK's beta tool runner, `client.beta.messages.tool_runner`, with `compaction_control` enabled (SDK-based compaction). On Opus 4.6, server-side compaction is recommended.

**Symptom.** While logging the runner's messages, you see the count fall to 1 even though the agent is partway through a unit of work, such as a support ticket that has been classified but not yet routed.

**Cause.** This is compaction working as designed. Compaction clears the entire conversation history and resumes from a single message containing a summary in `<summary></summary>` tags. Its trigger is token usage measured against `context_token_threshold`, and it takes no account of where one task ends and the next begins.

**Evidence from a real run.** In the Claude Cookbook tutorial "Automatic context compaction" of November 24, 2025, an agent handled five tickets of seven steps each. The history went from 31 messages to 1 when only 2 of TICKET-3's 7 steps were done. It went from 15 messages to 1 when TICKET-5 was 3 steps in.

**What to check.** Print the message left after the drop and confirm that it describes the unfinished item:

```python
messages_list = list(runner._params["messages"])
curr_msg_count = len(messages_list)
if curr_msg_count < prev_msg_count:
    print(messages_list[-1]["content"][-1].text)
prev_msg_count = curr_msg_count
```

This snippet runs inside `for message in runner:`, with `prev_msg_count` starting at 0. In the tutorial's run, the summary named the completed steps, the remaining steps and the fields still open, for example "Priority: NOT YET SET" and "Team: NOT YET ASSIGNED". Working from that record, Claude picked the ticket up again and continued to the rest of the queue.